At a large retailer, a backend engineer prefers a community build of the `review-checks` plugin over the one his employer rolls out. He installed it from another marketplace, saw that its hooks weren't running, and tried the usual remedy of switching off the other copy. Claude Code wouldn't let him.

The company's copy is turned on by the organization's managed settings. When two enabled plugins from different marketplaces share a manifest name, the managed copy holds the name, and only the holder's hooks run. Normally a user can disable or uninstall the holder and run `/reload-plugins` to hand the hooks to the remaining copy. A copy that managed settings turn on is the exception: he can't disable it, and the community build's hooks stay off for as long as both copies are installed, even though `/plugin` lists both as enabled.